`period[]` is an optional query parameter of List Effective Spend Limits, the Claude API endpoint available to Claude Enterprise organizations only. It narrows the report to the limit periods listed, with at most 3 entries drawn from `"daily"`, `"weekly"` and `"monthly"`. Without it, the response has one row for every period in which each member resolves a spend limit.

```bash
curl -g "https://api.anthropic.com/v1/organizations/spend_limits/effective?period[]=monthly" \
    -H 'anthropic-version: 2026-10-21' \
    -H "Authorization: Bearer $ANTHROPIC_API_KEY"
```